**GPLv3 software on the same medium as independent works**

Placing a GPL-covered work on a storage or distribution medium alongside separate, independent works does not extend the license to those other works, provided the compilation meets certain tests. The others are not extensions of the covered work, they are not combined with it into a larger program, and neither the compilation nor its copyright is used to restrict users' access or legal rights beyond what each work permits. The GNU General Public License v3.0 calls such a compilation an "aggregate". Anthropic's anthropics/skills repository carries the text in THIRD_PARTY_NOTICES.md, listed for FFmpeg 7.0.2.